`buckets` is the map in `main.tf` that lists a platform's Cloud Storage buckets for Enterprise Frontier Safeguards (EFS, beta) on Google Cloud, with one entry per chosen region (a group of Claude endpoints). This entry covers `us`:

```hcl
buckets = {
  us = {
    name           = "YOUR_BUCKET_US"
    location       = "us-west3"
    endpoint_group = "us"
  }
}
```

The `name` must be globally unique. Neither the name nor the location can be changed later.